Before installing anything, a freelance ghostwriter wants to know whether one plugin can cover everything he does for clients: finding topics, producing several kinds of text, and checking afterwards how posts did.

TechWolf's Content Studio plugin on the Claude plugin marketplace includes eight skills, each meant for a particular kind of request. Two handle orientation and setup: `content-studio` and `setup-content-studio`. Two generate ideas: `brainstorm-linkedin` and `brainstorm-opinion`. Three produce text: `write-blog-post`, `write-linkedin-post` and `write-opinion`. The eighth, `analyze-performance`, examines engagement across published posts. His three kinds of work map onto the two brainstorming skills, the three writing skills and the analysis skill, while the remaining two help him find his way and prepare a studio for a new author.